Editing an earlier message, the system prompt, or the tool definitions partway through a conversation can make a Messages API request fail on Claude Sonnet 5.6, even if it went through on Claude Sonnet 5.5. Whenever a request returns a thinking block to the API, everything preceding that block is verified as unchanged. A failed verification on Claude Sonnet 5.6 produces, by default, a 400 error saying that the block is "bound to a different conversation".